Sam cloned his personal fork of a library, so `origin` points at the fork on github.com. He copied a pull request link from the upstream project and passed it to `claude --worktree`, expecting Claude Code to download from the upstream repository named in the link.

Claude Code doesn't work that way. When `--worktree` gets a pull request or merge request reference, it builds a git worktree, a separate checkout, from a commit fetched from `origin`. The host and repository written in a URL are ignored. The host of `origin` decides the fetch path: for github.com, Claude Code fetches `pull/<number>/head`, and for gitlab.com it fetches `merge-requests/<number>/head`.

For Sam, a link to upstream pull request 42 makes Claude Code ask his fork for `pull/42/head`. To review the upstream change, he runs the command in a clone whose `origin` is the repository that holds the pull request.